A grant coordinator at a community theater has twelve separate PDFs to submit as one application. The funder's portal rejects large files, and the treasurer wants the budget pages alone in a spreadsheet.

All of these jobs fall within the PDF.net plugin for Claude. According to its listing in the Claude marketplace, it can merge up to 20 PDFs, so twelve files fit within the limit. It can compress PDFs, which helps with the portal's size problem. It can split a PDF by page range, which separates the budget pages from the rest. It also converts to Word, Excel or PowerPoint, and Excel suits the treasurer's request. The coordinator can ask for each step in the chat once the plugin is added.